**Support reply: "How do I give one session special instructions at creation?"**

Thanks for sending the request. You are using the Claude Managed Agents beta (header `managed-agents-2026-04-01`), and you tried two ways of giving a single session its own system-level instructions. Neither is supported, but a third way is.

**Your first attempt** put a `system.message` at the front of `initial_events`. That optional array seeds a session and starts the agent loop within the create call, with a maximum of 50 events. It accepts `user.message` and `user.define_outcome` and nothing else, so `system.message` and every tool-result kind are excluded. Since validation is all-or-nothing, your valid `user.message` did not go through on its own either.

**Your second attempt** added a top-level `system` field next to `"agent": "agent_abc123"`. When `agent` is a string ID or `{type: "agent", id, version}`, the system prompt lives on the agent, along with `model`, `tools`, `mcp_servers` and `skills`. The session request has no such fields.

**What works** is the overrides form of `agent`:

```json
{
  "agent": {
    "type": "agent_with_overrides",
    "id": "agent_abc123",
    "system": "You triage bug reports. Answer in short bullet lists."
  },
  "environment_id": "env_abc123",
  "initial_events": [
    { "type": "user.message", "content": [{ "type": "text", "text": "Triage the open reports." }] }
  ]
}
```

The override is local to this session. You may add `version` to the object, but it is optional here. The same object can also override `model`, `tools`, `mcp_servers` or `skills`.